**Bundled artifact libraries and the `builtin` SSH fallback (Claude Desktop)**

Chart.js, Grid.js and Mermaid started shipping with Claude Desktop in v2.37337.1, released on 2026-10-13, and they stayed available in artifacts even where an administrator had set `disableNonessentialServices`. Separately, that release settled how the app treated an unreadable SSH transport value: it counted as `builtin`. The key holding that value is `sshTransport`, which is in beta.